To see what Claude is searching a tool catalog for while a Claude API response streams, read the `partial_json` string in `content_block_delta` events whose delta type is `input_json_delta`. For a regex search on the word weather, the event looks like this:

```sse
event: content_block_delta
data: {"type": "content_block_delta", "index": 1, "delta": {"type": "input_json_delta", "partial_json": "{\"pattern\":\"weather\"}"}}
```

Such deltas belong to a block opened earlier by a `content_block_start` event. When that block has type `server_tool_use` and a name such as `tool_search_tool_regex`, with an ID such as `srvtoolu_xyz789`, it is a call to the tool search tool.